Marcus, a physiotherapy student, wants a clickable body map for studying muscle groups. He assumes that asking an AI for one will leave him with a block of code he has to save, set up and run somewhere else, and he has never done that.

With Claude, the fitting feature is artifacts. An artifact is a standalone, interactive output that Claude creates in a dedicated window next to the conversation. When someone asks for an interactive tool such as an anatomy explorer, Claude typically builds it as an artifact automatically, already rendered and ready to use.

So Marcus simply describes the explorer in the chat. In the typical case he doesn't need to name the feature at all: the tool appears in its own window beside the conversation, and he can start clicking through it there.